**Is there an API call to see whether people in our company asked for a specific connector?**

Yes. The Claude API has a Get Connector Request endpoint, `GET /v1/organizations/connector_requests/{directory_connector_id}`. You give it the ID of one connector's listing in the connector directory, and it retrieves your organization's Connector Request for that connector, meaning the gathered requests your current members made for it.

This endpoint belongs to the Connectors API, which is in beta and open to Claude Enterprise organizations only. Claude Platform (Claude Console) organizations cannot use it, and neither can organizations with HIPAA readiness enabled. Each call also needs the header `anthropic-beta: ce-connectors-2026-09-16`.